Sometimes Claude Tag, Claude working in Slack channels, needs to reach a host where no credential should be attached. The access bundle item for that case is a domain, added with `Add` on the bundle's page. Enter the host, and include the port if the service listens somewhere other than 443. Expect reads only at first: anything beyond read requests isn't allowed until someone changes the methods on the domain entry.